A desktop administrator at a logistics company wants developers using Code in Claude Desktop to work on remote servers instead of their laptops, and to start Claude Code through the company launcher. Claude Desktop v4.23118.0 (2026-11-05) added four relevant keys to the configuration reference; earlier versions already read them.

- `disableDesktopLocalSessions` (boolean) disables local Code sessions.
- `sshConfigs` (Beta, `object[]`) defines SSH connections.
- `disableWslSessions` (boolean) blocks WSL sessions.
- `claudeCodeProcessWrapperEnabled` (boolean) uses Claude Code's corporate launcher.

In JSON, the first two sit under `codeSurface` and the last two under `workspace`:

```json
{
  "codeSurface": { "disableDesktopLocalSessions": true },
  "workspace": { "claudeCodeProcessWrapperEnabled": true }
}
```

She leaves `disableWslSessions` out of this file, since it is read from an MDM profile only and is ignored in a local file, from a bootstrap server or from the Admin Console.